Building a dashboard over its bucket, a coworking-space company plans to cache review files by object name and never refetch them. The files relate to its Claude-based room-booking assistant under Enterprise Frontier Safeguards (EFS). The developer checks whether the write rules support that assumption.

They differ by prefix. In the CloudFormation template for a customer-held Amazon S3 bucket, every write by the review role under `review-cases/*`, `review-summaries/*` and `review-notices/*` must use SSE-KMS encryption (`aws:kms`) and name the stack's key by ARN. Only the statement for summaries and notices, `ReviewCreatesSummariesAndNotices`, adds this condition:

```yaml
"Null":
  s3:if-none-match: "false"
```

It requires `If-None-Match`, so S3 rejects a write onto a name that is taken. The statement for cases, `ReviewWritesCasesNamingTheKey`, has no such condition. The policy therefore does not stop a case write from landing on an existing name, and the cache should allow for that.